Push notifications need to be short, yet the eval for a fitness app's message writer on the Claude API keeps crowning the wordiest candidate. The developer uses a second model to score the messages and has said nothing to it about length.

The cause is verbosity bias. An LLM judge, meaning a model that grades other outputs, reliably prefers longer answers unless it is told otherwise. Left alone, that preference would steer the developer toward prompts that pad their messages.

The fix belongs in the judge's prompt: tell the judge not to reward length for its own sake. A line such as "Do not score a message higher merely because it is longer" states it directly. After adding it, the developer scores the candidates again, since the earlier results came from a judge with no such instruction.